**How quickly does the clock run once an exploited MCP vulnerability is escalated under EU rules, and does anyone write down the timing?**

The EU Cyber Resilience Act (CRA) sets short deadlines for the reports made by the Linux Foundation CRA steward, who supports the Model Context Protocol (MCP) project. They start with an early warning within 24 hours and a fuller notification within 72 hours. These deadlines concern CRA escalations, meaning actively exploited vulnerabilities and severe incidents. As for the timing, the security advisory, if there is one, records two moments: when the MCP project first learned of the problem and when the steward was notified.